**Newbie here. With Claude structured outputs in Java I never write a JSON schema, I just hand over a class. Who checks that the schema is acceptable?**

Two checks happen. Structured outputs support a subset of the JSON Schema language, and the Claude Java SDK automatically generates a schema from your class to align with that subset.

The first check is local validation. Calling `outputConfig(Class<T>)` validates the schema derived from the class you pass, and no request is sent for this. The second is remote validation: the API validates the JSON schema too, once it receives your request. The two can disagree when the SDK version is outdated, in which case local validation might reject a schema that remote validation accepts.